# Worked example: a code reviewer in about 20 lines with the Claude API

The goal is a one-file TypeScript script that hands a faulty function to `claude-sonnet-5` and prints a short review. It needs the Anthropic TypeScript SDK, which you add to the project with `npm install @anthropic-ai/sdk`.

```typescript
import Anthropic from "@anthropic-ai/sdk";

const client = new Anthropic();

const buggyCode = `
function add(a, b) {
  return a - b;
}
`;

const response = await client.messages.create({
  model: "claude-sonnet-5",
  max_tokens: 2048,
  system: "You are a terse senior code reviewer. Give feedback in one paragraph.",
  messages: [
    { role: "user", content: `Review this code:\n${buggyCode}` },
  ],
});

for (const block of response.content) {
  if (block.type === "text") {
    console.log(block.text);
  }
}
```

The opening two statements import `Anthropic` from the package and build the client that sends the request.

Next comes the input. The function to be reviewed is kept in the string `buggyCode`, and a template literal places it inside the user message after the words "Review this code:".

The `system` parameter holds the system prompt, the text that sets the persona Claude adopts. A terse senior reviewer is wanted here rather than a chatty one, so the prompt says exactly that and asks for a single paragraph. Note its position: `system` sits beside `model`, `max_tokens` and `messages` at the top level of the request.

The final loop prints the answer. A response can mix different kinds of blocks (units of output such as text, tool calls or thinking), so the script checks `block.type` and prints `block.text` only for text blocks.

When the script runs, `claude-sonnet-5` notices that `add` subtracts its arguments and reports this in one paragraph.